An engineering manager assumed Claude was already running a vulnerability review on the code it writes in Slack, but no thread has ever mentioned one. He asks Dana, who administers Claude Tag, what is missing.

The review comes from Anthropic's **Security Guidance** plugin, which is off by default. Dana can add it in two places:

- **All of Slack:** in **Organization settings > Claude Tag**, under **Claude's access**, she selects the **Skills and plugins** tab, clicks **Add**, picks the plugin, and clicks **Add**. To limit it afterward, she opens its page from that tab and uses **Assign access**.
- **Wherever a bundle applies:** on the bundle's page, under **What's in it**, she clicks **Add** and chooses **Plugin**.

New threads in the covered channels pick the plugin up. A thread already running keeps the plugins it began with, so the manager needs to start a fresh one.